**Q: Do an organization's data terms change whether Claude can draw in Claude Desktop on 3P?**

They do when the organization manages Claude Desktop on third-party (3P) from the Enterprise Admin Console. Two terms matter, and each affects a different feature.

If the organization is HIPAA-ready, Claude doesn't draw in conversations, so the charts, diagrams, and question forms that it can otherwise show in a frame served by the app don't appear. If the organization has zero data retention, Claude Code's chart tool is off. That is the tool Claude can otherwise use in Code sessions on macOS or Linux in version 19.28495.1 or later.